**I've honestly never opened Cowork and barely know what it is. Would Anthropic's "Building your first workflow with Cowork" webinar be over my head? I assumed it was for people who already use it.**

That assumption is mistaken. Anthropic describes "Building your first workflow with Cowork" as "Ideal for brand new users". The session gives an overview of three things: what Cowork is, how to get started with it, and how to get the most value out of it as what Anthropic calls "your agentic partner". Someone who has never opened Cowork is the intended audience. The webinar is led by Anthropic's Customer Success Team, and it explains the basics, such as connectors, skills and plugins, in simple terms.